A platform engineer maintains the catalog of add-ons that his colleagues install into Claude Code. One new add-on lives only in a git repository, and he is about to list it the way he listed those published to a package registry, with `github:acme/formatter` as the package.

Claude Code would refuse that entry. In a marketplace, the catalog Claude Code installs plugins from, the `package` value of an `npm` plugin source has to be one of these:

- a registry package written as `name`
- a registry package with a version, written as `name@version`
- a link to a tarball file

A plugin kept in a git repository belongs under a different source type: `github`, `url`, or `git-subdir`. If he leaves the git reference in an `npm` source, his colleagues see `An npm plugin source must name a registry package`, so he switches the entry to a `github` source.